A Claude Developer API key that was switched off and now can't be switched back on may be held up by an organization setting. Keys stopped with **Disable** at `platform.claude.com/keys/api-keys` in the Claude Console normally return to service through **Re-enable**, but not while **Allow creating new API keys** is off. To see which state a key is in, read its `status` from the Admin API, where `"inactive"` means disabled and `"active"` is what a re-enabled key shows.